**Surely the best eval set for an agent is a batch of past cases that our experts select and export for us?**

Anthropic's forward deployed engineers disagree. In their agent-building playbook, they say the best starting point is a snapshot of every production system the agent reads, covering all cases in a period, rather than cases that subject matter experts (SMEs) pick and export by hand.

They give three reasons. The team skips hillclimbing (iteratively refining the agent against its evals) on offline historical data and then reworking the agent once it meets live data. Setting up the production environment moves to the front of the schedule. And SMEs spend their time reviewing the agent's output and marking its mistakes instead of crafting test cases.